# Workspaces in the Claude Console

A Claude Console organization can be divided into Workspaces, which are collaborative spaces where teams separate their API resources by use case. A company might keep one Workspace for a customer support bot and another for an internal search tool, both inside the same organization. An organization can have at most 100 Workspaces.

## Creating one

Creating a Workspace is reserved for Organization Admins. After logging in to the Claude Console, the admin opens the Workspaces page at platform.claude.com/settings/workspaces and clicks "Create workspace." That opens the Create workspace page at platform.claude.com/settings/workspaces/new, which asks for a name and a color. The color helps people identify the Workspace in the Console. A second click on "Create workspace" finalizes it, and the new entry appears in the list of Workspaces.

## Changing one

The name and the color can both be changed later. In the Workspaces list, click the ellipsis next to the Workspace, select "Edit details," modify either setting, and click "Save" to apply the change.

## The default Workspace

The default Workspace follows stricter rules. It keeps its name and color, since neither can be edited. It cannot be archived or deleted, and it does not accept a spend limit of its own. To manage it, go to the API keys page at platform.claude.com/settings/keys and select "Default" from the Workspace dropdown menu. A team that wants a descriptive name or a separate spend limit for a project therefore needs an Organization Admin to create a Workspace for it.